**Q: Didn't Block set a target of saving 30% of employee time with AI?**

It did. Anthropic's case study on Block, which covers the company's use of Claude in Databricks with its codename goose AI agent, says Block aimed to save 30% of employee time through AI in 2025. That was a goal rather than a reported result. The broader aim was to move from being constrained by delivery speed to being limited only by how fast Block can innovate. Bradley Axen, Block's Principal Data and Machine Learning Engineer, argued that the ceiling is higher than saving 100% of a person's time, because a whole team of agents can work on that person's behalf and do more than they could alone.